**Q: After running tools, can my MCP server send just the results in the next sampling request?**

The follow-up `sampling/createMessage` request in the Model Context Protocol tool loop carries the conversation history. Its `messages` list the original user message, the assistant message with its `tool_use` blocks, and then a user message with the `tool_result` blocks. It also includes the `tools` array again:

```json
{
  "method": "sampling/createMessage",
  "params": {
    "messages": [
      { "role": "user", "content": { "type": "text", "text": "What's the weather like in Paris?" } },
      { "role": "assistant", "content": [{ "type": "tool_use", "id": "call_abc123", "name": "get_weather", "input": { "city": "Paris" } }] },
      { "role": "user", "content": [{ "type": "tool_result", "toolUseId": "call_abc123", "content": [{ "type": "text", "text": "Weather in Paris: 18°C, partly cloudy" }] }] }
    ],
    "tools": [
      {
        "name": "get_weather",
        "description": "Get current weather for a city",
        "inputSchema": { "type": "object", "properties": { "city": { "type": "string" } }, "required": ["city"] }
      }
    ],
    "maxTokens": 1000
  }
}
```

Sampling is deprecated as of protocol version `2026-07-28`, so new implementations SHOULD NOT adopt it.